**Q: I'm new to this. I pulled up one of our Slack workspaces for Claude Tag and several settings came back as null. That means nobody set them on this workspace and it picks them up from elsewhere, yes?**

That's right. The Get Slack Workspace endpoint, part of the Claude API's beta organization endpoints, returns one Slack workspace and its settings:

```
GET /v1/organizations/claude_tag/slack_workspaces/{id}
```

By default, the `settings` field holds only what the workspace itself stores. A null there means that the setting is not set on the workspace and is inherited. To see what applies once the organization's Slack defaults are taken into account, pass `include_inherited=true`.